The per-customer workspace isolation policy for Claude Platform on AWS has two IAM statements and restricts a role to a single workspace:

```json
{
  "Version": "2012-10-17",
  "Statement": [
    {
      "Effect": "Allow",
      "Action": "aws-external-anthropic:*",
      "Resource": "arn:aws:aws-external-anthropic:us-west-2:123456789012:workspace/wrkspc_01AbCdEf23GhIj"
    },
    {
      "Effect": "Allow",
      "Action": "aws-external-anthropic:CallWithBearerToken",
      "Resource": "*"
    }
  ]
}
```

Statement two enables API key authentication and is omitted for a SigV4-only role. Neither statement grants `AssumeConsole`, the action for opening the Claude Console. It does not bind to a workspace ARN, and a role limited to one workspace should not have it.